Someone who stopped ip-legal setup partway through does not have to repeat their earlier answers. On the next run, the saved partial configuration is detected, and Claude is instructed to say where the user paused and offer two paths: continue from that point, or begin again from the start. Re-asking questions that already have answers is ruled out. The command that triggers this resume behavior is `/ip-legal:cold-start-interview`, which runs the cold-start interview skill in Anthropic's claude-for-legal repository.